A couple of hours spent running real workflows converted skeptics of Claude Cowork, and it happened after that hands-on time, not after a demo. Anthropic's deployment guide gives this account of one company's pilot, which used Cowork with Claude Enterprise among teams that do not normally build software. The company in question was Thomson Reuters.